A colleague showed Yuki some review agents at a meetup, and back at her desk at a weather-data startup she wants them available for her own work. She only needs to know how to get them set up.

The README for the PR Review Toolkit plugin, which bundles six pull request review agents, says to install it from your personal marketplace. The steps are to run `/plugins`, find the entry named "pr-review-toolkit", and install it:

```bash
/plugins
# Find "pr-review-toolkit"
# Install
```

The README also says the plugin can be added manually to settings if needed. After installing, Yuki can try a request such as "Review my recent changes", which is listed as a trigger for the `code-reviewer` agent.